**I'm new to the Griffin31 plugin for Claude. I assumed I'd have to ask for the get-started skill by name before anything happens. Is that so?**

No, a greeting is meant to be enough. The description of the `get-started` skill tells Claude to start there, before replying, whenever the engineer greets Griffin or Griffin31. The examples it gives are "hi", "hello" and "hey Griffin". The same instruction applies when the engineer starts work on a tenant, so the skill covers that case even without a greeting. According to its description, the skill opens the Griffin31 account and aims to get to fixing fast.